**`thread_continue_in_flight` and its two siblings**

`thread_continue_in_flight` belongs to a set of three error codes that the SDK thread helper absorbs on Claude message threads (beta). The others are `thread_already_continued` and `thread_not_found`. A continue request sends only new messages and points at the previous response `id`. When one comes back with any of these codes, the helper replays: it puts the entire conversation into a fresh create request and sends that request once.